Looking up one skill by its ID

Marta maintains an internal dashboard for a logistics company. A colleague has pasted a skill ID into a ticket and asked her what it refers to. She wants the details of that one item, fetched directly by the identifier she already holds.

The Claude API has an endpoint for this, called Get Skill, which belongs to the beta part of the API reference. It retrieves a single skill through a GET request, with the ID placed in the URL path:

```
GET /v1/skills/{skill_id}
```

Marta substitutes the ID from the ticket for `{skill_id}` and sends the request. Get Skill fits her need because it addresses exactly one skill, and a successful call answers with a `BetaSkill` object describing it.